The `anthropic_telemetry_destination` data source in Anthropic's Terraform provider takes a single required argument, `destination_id`. It is a string containing the ID of the OpenTelemetry destination to read, and such IDs have the form `tdst_...`. Everything else in the data source's schema is read-only.

```hcl
data "anthropic_telemetry_destination" "example" {
  destination_id = "tdst_..."
}
```